File-sourced `document` content blocks are counted across the entire `initial_events` list of a Claude Managed Agents session create request, not per event. More than 100 of them in total makes the request fail with 400. A separate limit applies to size: a request body over 32 MB fails with 413. In both cases the request is rejected and the session is not created.